The access-ladder reference of the custom-connector skill in Anthropic's Claude for Manufacturing plugin sets a boundary on what a skill does: a Claude skill produces artifacts and does not stand up or host infrastructure. It sums up the pattern across all seven tiers this way: "the skill removes the thinking, the research and the writing; a person performs the privileged action." The reference describes this as the same approval boundary the rest of the plugin runs on, and as what makes a connector skill safe to ship.